**Access to Enterprise Frontier Safeguards is granted per organization**

Enterprise Frontier Safeguards (EFS) is a beta feature that is turned on workspace by workspace, but access to it belongs to the organization. On Claude Platform, that access comes from one act: a person with the Organization Admin role in the Claude Console accepts the EFS terms. The act is unnecessary when the Anthropic account team has already granted access. It is open only to eligible organizations, so one that Anthropic hasn't approved applies for EFS first.

Three limits apply. EFS serves the organization's internal use only, unless Anthropic approves the company to offer EFS to its customers. An organization that has HIPAA readiness turned on can't get it. Some Anthropic access programs can't be combined with it, which is why a company tells its account team or Anthropic support which programs its organizations use. The Cyber Verification Program is one that can be combined.

The admin finds **Accept terms** on the **Enterprise Frontier Safeguards** card at https://platform.claude.com/settings/programs, the Programs page. When the button isn't there, the admin signs in to the Verification Portal at https://portal.anthropic.com, selects the organization and accepts there.

Acceptance doesn't turn EFS on for any workspace, yet it turns on the Compliance API, which starts recording activity. This happens for the accepting organization and for any other eligible organization linked to the Verification Portal profile, and an organization linked later can get it too. It doesn't spread to a Claude Console organization's parent organization or to the other organizations under that parent. In a Claude Console organization that has EFS, the customer can't turn the Compliance API off themselves.